**Broadcasting or targeting a custom message in a Zoom session on Linux**

To message everyone in a Zoom Video SDK session or just one person, a Linux app uses the same call and changes only the recipient argument. The partner-built Zoom plugin in Anthropic's knowledge-work-plugins repository shows both forms on the channel that `getCmdChannel()` returns:

```cpp
m_cmdChannel = m_sdk->getCmdChannel();

m_cmdChannel->sendCommand(nullptr, command.c_str());  // all participants
m_cmdChannel->sendCommand(user, command.c_str());     // one user
```

Passing `nullptr` makes the message a broadcast, while passing `user` delivers it to that participant. Whoever receives it handles it in the `onCommandReceived(sender, command)` callback of the command channel.